Sourcing, in the social studies reference of Anthropic's `k12-lesson-differentiation` skill, means asking "who produced this, why, and under what conditions?" The reference calls it the foundational disciplinary skill and the prerequisite for contextualization and corroboration. Claude is told to treat sourcing as a taught routine and not an assumed capacity, since disciplinary thinking skills do not follow a strict grade-level progression.